**Q: I set up permission relay on my Claude Code channel, so I assumed every dialog would reach my chat app. The project trust prompt never did. Bug?**

That is expected behavior. Permission relay, which lets a two-way Claude Code channel (an MCP server bridging a session to an outside system) forward prompts to another device, covers tool-use approvals such as `Bash`, `Write`, and `Edit`. Two kinds of dialog are excluded: project trust dialogs and MCP server consent dialogs. Those appear only in the local terminal, so someone has to answer them there. Your chat app handles requests to run a command or change a file.

Channels are a research preview feature, and Team and Enterprise organizations have to enable them explicitly.